**Every clue writer says "finished", yet the puzzle is stuck**

At a crossword publisher, agents fill grids and draft clues in parallel threads of one session on Claude Managed Agents. The editor's tool looks at each thread's reason for stopping. One evening the clue-writing thread reported a normal finish, the tool raised no warning, and the next instruction failed because the session had reached its budget.

The tool read the wrong level. A thread paused by the spending cap usually emits `session.thread_status_idle` with `stop_reason: budget_reached`. When its final model request completes the turn and crosses the cap at once, however, the thread reports `end_turn`. The session still reports `budget_reached` in that case.

The fix is to detect the pause from the session-level `stop_reason`, carried by `session.status_idle`, and to treat thread-level stop reasons only as detail about individual threads.